# Reference: four controls for keeping and removing Cowork data

Cowork in the Claude apps has several controls that touch task data, and each does a different job. They are described here for the experience in which chat and Cowork are combined, where the message box has no separate **Chat** and **Cowork** options.

**`/export` saves a transcript.** Type it inside an earlier task that ran on your computer and stayed there. Timing matters on Enterprise plans: once an admin turns off Cowork for your role or organization, those tasks open read-only, so save the transcript first.

**Export Cowork data keeps a copy of everything.** This option belongs to a card about tasks that stayed on your computer, which may appear on the Claude Desktop home. It is available if that card is shown.

**Deleting a session removes fetched copies.** A task in the cloud works from copies of individual files that Claude fetched from folders you connected on your computer. For Pro, Max, and Ultra plans, deleting the session deletes those copies as well, per Anthropic's data retention practices.

**Help improve our AI models governs use of conversations.** Found under **Settings > Privacy**, this setting determines whether your conversations are used to improve Claude. That rule is stated for Pro, Max, and Ultra plans.

| Goal | Control |
| - | - |
| Save the transcript of one local task | `/export` |
| Keep a copy of everything from local tasks | **Export Cowork data** |
| Remove file copies fetched to the cloud (Pro, Max, Ultra) | Delete the session |
| Decide whether conversations improve Claude (Pro, Max, Ultra) | **Help improve our AI models** |